A user who is not the host of a Zoom meeting and wants all AI Companion features switched sends the host a request. In the Zoom Meeting SDK for Windows, as shown by the partner-built Zoom plugin in Anthropic's knowledge-work-plugins repository, both directions go through `IMeetingAICompanionController`. Asking for the features to be turned on means checking `CanRequestTurnOnAllAICompanions()` and then calling `RequestTurnOnAllAICompanions()`. Asking for them to be turned off uses names spelled with a lowercase "off", `CanRequestTurnoffAllAICompanions()` followed by `RequestTurnoffAllAICompanions()`:

```cpp
if (aiCtrl->CanRequestTurnoffAllAICompanions()) {
    aiCtrl->RequestTurnoffAllAICompanions();
}
```